**Q: If I only set `WORKSHOP_KEY` on the Agent Battle event server, I can just use it to sign in to the admin panel too, right?**

No, the server never falls back to the workshop key. On the Agent Battle event server in anthropics/cwc-workshops, `ADMIN_KEY` is a required variable: it is the facilitator key for `/admin` and `/api/admin/*`. It must stay private and be different from `WORKSHOP_KEY`, which is the secret shared with participants' bots.

When `WORKSHOP_KEY` is set and `ADMIN_KEY` is not, the server generates an unguessable ephemeral admin key of its own. The admin panel then stays unreachable until you set `ADMIN_KEY` explicitly.